**Keep files available during a threaded conversation**

Files used in a server-held conversation on the Claude Messages API have to remain available for as long as that conversation is in use, because the server keeps only references to them. It does store the conversation that goes to the model, along with the create request's `system` prompt and `tools`. It also keeps a fingerprint for verifying that later requests leave the fixed fields unchanged. Together these make up a message thread, in beta under the header `message-threads-2026-08-12`.